The Life Sciences AI Adoption Index, a pre-pilot self-assessment in Anthropic's Enterprise AI Transformation Guide for Life Sciences, evaluates an organization on nine dimensions. They are executive commitment, data infrastructure, technical capabilities, regulatory and compliance readiness, change management, cross-functional collaboration, AI and ML maturity, validated data and IP governance, and budget and resources. Each of the nine gets its own score.